API access is the plan feature to check before trying to manage LinkedIn from a Claude conversation with Taplio. Holding a Taplio account is only part of the requirement: the plan has to include API access, and the user's LinkedIn has to be connected. These are the prerequisites that Taplio lists for its plugin on the Claude marketplace.